Claude Opus 5.5 (`claude-opus-5-5`) offers fast mode, which delivers up to 2.5x higher output tokens per second, in these places:

| Platform | APIs with fast mode available |
| --- | --- |
| Claude API | Messages API, Managed Agents |
| Claude Models on Google Cloud (Anthropic managed) | Messages API, Managed Agents |
| Microsoft Foundry (hosted on Azure) | Messages API |

Fast mode for this model is not listed on Claude Models on Google Cloud (Google managed) or on Microsoft Foundry (hosted on Anthropic).